**`stream(&session.id)` covers only the future (Claude Managed Agents, Rust SDK)**

`client.beta().sessions().events().stream(&session.id).await?` subscribes a Rust program to a Claude Managed Agents (beta) session. The subscription starts at the moment of the call and carries only events that come after it is opened. For that reason the opening user message is sent once the stream exists.

```rust
use anthropic::types::beta::sessions::events::{BetaManagedAgentsEventParams, EventSendParams};

let events = client.beta().sessions().events();
let mut stream = events.stream(&session.id).await?;
let first = BetaManagedAgentsEventParams::user_message("List the files in the project");
events.send(EventSendParams::builder().session_id(&session.id).events([first]).build()).await?;
```